**Q: Are there Claude interfaces where a schema enforcement failure is reported under some other label?**

Two report it under values that are easy to misread. The underlying event is `schema_enforcement_failed`, the stop reason that models later than Claude 5.5 can return when a structured outputs response doesn't match its schema. In batch results, the result type is `succeeded`, so that label is no evidence that the JSON matches. With OpenAI SDK compatibility, `finish_reason` is `length`. That is the same value you get at the token limit, so `finish_reason` alone can't tell the two causes apart. Either way the JSON can be absent or cut short, and a response that failed enforcement should be discarded.